Each morning a part-time trader named Priya asks the same three questions. Which coins moved most? Is anything unusual happening in derivatives positioning? What are the most successful traders doing? Checking hundreds of markets by hand takes longer than she has before work.

The OKX-Global-ATK-Simple plugin in the Claude marketplace addresses all three through its read-only connector to the OKX crypto exchange. According to the listing, it can screen the market for top movers and for OI anomalies, where OI stands for open interest. It can also track smart-money signals, meaning signals that come from top traders.

Screening narrows the whole market down to the instruments that stand out, which is the shortlist Priya needs. She enables the plugin with the "Add to Claude" link on its listing.